**Hook messages that arrive all at once at startup**

If a TypeScript Agent SDK app receives a `SessionStart` or `Setup` hook's started, progress and response messages in a single batch after the hook is done, check the Claude Code version. That batching was the behavior of v2.1.169 through v2.1.203. The SDK's patch number tracks the Claude Code version it bundles, so upgrading the SDK changes the bundled binary. Live delivery came back in Claude Code v2.1.204.